**knowledge-synthesis skill: four content anti-patterns**

Knowledge-synthesis, the skill in Anthropic's enterprise-search plugin (knowledge-work-plugins GitHub repository) that merges search results into one answer, has a "Do not" list for Claude. Four of its entries are: including irrelevant results just because they matched a keyword, burying the answer under methodology explanation, omitting source attribution, and summarizing so aggressively that useful detail is lost.